Which location, and whose bill? A board-game publisher's developer faces both questions when pointing the rules-explainer agents at Google Cloud. They run on a self-hosted Claude Managed Agents server.

To use Claude Models on Google Cloud (Google managed), the server's settings file needs the `vertex` provider, a region, and a project:

```yaml
inference:
  provider: vertex
  region: us-east5
  project_id: my-project
  model_id_overrides:
    claude-haiku-4-5: claude-haiku-4-5@20251001
```

`region` is required. Its value is either a location of Google Cloud's Agent Platform that offers the models in use, such as `us-east5`, or `global`. `project_id` answers the billing question: calls are made in that project and billed to it.

The `model_id_overrides` lines are for an account that has a model under a different ID from the one the server sends. They map the Claude API ID to the account's ID, and both must name the same model.